A craft brewery's cellar assistant adjusts fermentation tanks through tools, and the head brewer wants one change at a time. The developer knows that `disable_parallel_tool_use: true` inside the Claude API's `tool_choice` object stops multiple tool calls per response, but is unsure which type to pair with it.

One question settles it: is a reply made only of text acceptable?

- **Yes.** Use `auto`, the default type. Claude calls at most one tool and may answer in words, which suits a brewer asking what a reading means.
- **No.** Use `any` or `tool`. Claude calls exactly one tool, which suits a job that must always log an adjustment.

The model can narrow the choice. Models without forced tool use return a 400 error for `any` and `tool`, so the fallback there is at most one call:

```json
{"type": "auto", "disable_parallel_tool_use": true}
```